# Comparison: list and delete results across Rust SDK resources

Anyone writing shared Rust helpers over the Anthropic Rust SDK (`anthropic-sdk-rust`) needs to know which return types are uniform between resources and which are not. This comparison takes files, user profiles and organization external keys. All types are the ones obtained by awaiting the call.

| Accessor | List call and type | Delete call and type |
| --- | --- | --- |
| `client.files()` | `list(FileListParams)`: `Page<FileMetadata>` | `delete(FileDeleteParams)`: `DeletedFile` |
| `client.user_profiles()` | `list(UserProfileListParams)`: `Page<UserProfile>` | `delete(UserProfileDeleteParams)`: `DeletedUserProfile` |
| `client.organization().external_keys()` | `list(ExternalKeyListParams)`: `Page<ExternalKey>` | `delete(ExternalKeyDeleteParams)`: `ExternalKeyDeleteResponse` |

Listing is consistent, since all three return the generic `Page` type around the resource's own type. Deletion results are named in two ways: files and user profiles use a `Deleted` prefix, while external keys use a `DeleteResponse` suffix.

The method that adds a resource varies too. A file is added with `upload(FileUploadParams)`, which sends `POST /v1/files` and returns `FileMetadata`. Profiles use `create(UserProfileCreateParams)` at `POST /v1/user_profiles`, returning `UserProfile`. External keys use `create(ExternalKeyCreateParams)` at `POST /v1/organizations/external_keys`, returning `ExternalKey`.

User profiles and external keys both have `retrieve` and `update` methods that return the resource type, and both updates are `POST` requests to the item's path, `/v1/user_profiles/{user_profile_id}` or `/v1/organizations/external_keys/{external_key_id}`. Of the three accessors, only external keys has `validate(ExternalKeyValidateParams)`, which posts to `/v1/organizations/external_keys/{external_key_id}/validate` and returns `ExternalKeyValidateResponse`.